Having Claude Opus 4.8 take over when Claude Fable 5.2 declines a request on policy grounds takes three things in Go: the beta messages method, a beta flag and a list of fallback models. On the Claude API or Claude Models on Google Cloud (Anthropic managed), these are `client.Beta.Messages.New`, `anthropic.AnthropicBetaServerSideFallback2026_07_01` and the `Fallbacks` field of the Anthropic Go SDK.

```go
resp, err := client.Beta.Messages.New(ctx, anthropic.BetaMessageNewParams{
    Model:     "claude-fable-5-2",
    MaxTokens: 16000,
    Betas:     []anthropic.AnthropicBeta{anthropic.AnthropicBetaServerSideFallback2026_07_01},
    Fallbacks: anthropic.BetaFallbacksParamUnion{
        OfBetaFallbackArray: []anthropic.BetaFallbackParam{{Model: anthropic.ModelClaudeOpus4_8}},
    },
    Messages: []anthropic.BetaMessageParam{ /* ... */ },
})
```